A museum is about to ship an audio-guide script generator, and its developer plans a nightly job that sends twenty fixed prompts to Claude just to detect whether Anthropic has swapped the model underneath him.

Choosing the right kind of name already addresses that worry. On Claude Platform, every model ID stands for one pinned version of a model. A Claude API request that names `claude-opus-4-7` reaches the same underlying model for as long as that ID exists.

The promise has a boundary. It applies to model IDs, and it does not extend to the convenience aliases that the Claude API accepts for some earlier models. `claude-haiku-4-5`, for instance, is an alias, a short name that follows the most recent dated snapshot of its minor version. To pin Claude Haiku 4.5, he sends the full ID, `claude-haiku-4-5-20251001`.